**`tool_use_input_max_bytes` and `tool_result_max_bytes`**

`tool_use_input_max_bytes` and `tool_result_max_bytes` cap how many bytes of each tool block the Compliance API local session messages endpoint (Claude Enterprise) returns. Each defaults to 10,000 bytes. Passing `-1` selects the server maximum of about 1 MiB for each string, `0` returns 400 Bad Request, and values above the maximum are clamped to it. `text` blocks are always capped at about 1 MiB, no parameter raises that, and one at the bound carries `"truncated": true`.

```bash
curl --fail-with-body -sS \
  "https://api.anthropic.com/v1/compliance/apps/sessions/local/clls_01HxKpLmNoPqRsTuVwXyZaBc/messages?tool_result_max_bytes=-1" \
  -H "x-api-key: $ANTHROPIC_COMPLIANCE_ACCESS_KEY" \
  -H "anthropic-version: 2026-10-21"
```